Branch managers at a bakery chain upload ingredient price lists, and Claude is supposed to compute the cost of each recipe. On the chain's Microsoft Foundry deployment, every attempt comes back with a 400.

The cause is the hosting option. Foundry deployments are either Hosted on Anthropic or Hosted on Azure, and this one is Hosted on Azure. The Files API (for the uploads) and the code execution tool (for the arithmetic) work on Foundry only in Hosted on Anthropic deployments. Agent Skills in the Messages API and programmatic tool calling follow the same rule and also return a 400 on Hosted on Azure.

The fix is a Hosted on Anthropic deployment, the first-party Claude API or Claude Platform on AWS, where all four features are generally available (GA). Switching to Amazon Bedrock or Google Cloud Vertex AI would not help, because neither supports any of the four.